`/fork` in Claude Code copies the current conversation into a new background session, and it also gives that copy an isolation instruction. Claude Code tells the copy to create a worktree of its own before making code changes. The exception is a copy that edits in place, which does not get the instruction. The isolation instruction requires Claude Code v2.1.221 or later.